**Code review: a Python summarizer for Claude Compliance API activities**

The function under review turns one parsed entry from the `data` array of `GET /v1/compliance/activities` into a line of text.

```python
def summarize(a):
    t = a.get("type")
    if t == "platform_federation_rule_workspace_removed":
        return f"Workspace {a['workspace_id']} deleted"
    if t == "platform_file_deleted":
        return f"File {a['id']} deleted"
    if t == "platform_memory_store_archived":
        return f"Store {a['memory_store_id']} frozen; no changes possible"
```

**Comment 1.** The first message misreads the event. A PlatformFederationRuleWorkspaceRemoved object records that a federation rule was disabled for a workspace. `federation_rule_id` names the rule, and `workspace_id` is the tagged ID of the workspace for which it was disabled. The event says nothing about the workspace being deleted.

**Comment 2.** The second branch reads the wrong field. `platform_file_deleted` is logged when a file is deleted through `DELETE /v1/files/{file_id}`, and the deleted file's tagged ID is in `file_id`. The `id` field is also optional, so `a['id']` can raise `KeyError`.

**Comment 3.** The third message overstates what archiving does. An archived agent memory store rejects new memory writes and cannot be attached to new sessions, yet deletion and redaction are still permitted for privacy scrubbing.

The revised version follows.

```python
def summarize(a):
    t = a.get("type")
    if t == "platform_federation_rule_workspace_removed":
        return (f"Rule {a['federation_rule_id']} disabled "
                f"for workspace {a['workspace_id']}")
    if t == "platform_file_deleted":
        return f"File {a['file_id']} deleted"
    if t == "platform_memory_store_archived":
        return (f"Store {a['memory_store_id']} archived: no new writes "
                "or new sessions; deletion and redaction allowed")
```